**Troubleshooting sign-in around a self-hosted Claude Managed Agents upgrade**

These entries cover upgrades from release 0.17.0 or earlier.

**All tokens from one identity provider are refused during a move to HTTPS.**
Compare the provider's `iss` claim with `issuer_url` in the running release. Any difference makes the server turn away all of that provider's tokens, which is why the two must change simultaneously. Afterward, copy the same `issuer_url` into the new release's settings.

**Callers can't reach their own resources, or can reach someone else's.**
Ownership is recorded as the issuer entry's `name` plus the caller's subject, the ID that `subject_claim` selects. A different provider, a renamed entry, or changed subjects can cause either symptom. Prevent it by keeping all three the same and by verifying, before the move, that every caller's subject is identical at the HTTPS address. If the subjects differ, don't continue. Follow the documentation in the new archive.

**The new release won't start, and sign-in uses Google or GitHub Actions.**
Review your `roles` entries. Providers like these give every customer the same `issuer_url`, so people outside your organization can hold valid tokens and only `roles` keeps them out. The startup check refuses certain unsafe entries without detecting all of them. Bring the issuer entry in line with the rules for providers that other organizations share.

**A client gets `401` after the server API key was replaced.**
Check whether it still sends `<pick-a-strong-server-api-key>`. That sample value is publicly known and the new release won't start with it, so it gets replaced on the running release, while no session runs, by a key from `openssl rand -hex 32`. Give the client the new key.